**Q: I paused my Claude subscription for a while and just reactivated it. I expected my routines to pick up where they left off, but nothing has run. Is something broken?**

Nothing is broken. Routines are now called scheduled tasks in Claude Code, and while your subscription is paused, these cloud tasks are put on hold and don't run. Reactivating the subscription doesn't restart them: once it's active again, you have to turn them back on yourself.

You can manage your scheduled tasks at claude.ai/code/routines, an address that keeps the earlier name. Cloud scheduled tasks in Claude Code are in research preview.